The term connected GitHub organization, as used for Bundle repositories in the Claude Tag API (beta, Claude Enterprise organizations only), excludes two cases: a personal GitHub account and a suspended GitHub App installation. Reach follows the installation. On github.com and on a GitHub Enterprise host alike, the GitHub App reaches the repositories that its installation covers.